**Four mistaken beliefs about Anthropic's text watermark**

Developers who first hear that Claude's generated text carries a watermark often guess wrong about what it involves. These four guesses are worth correcting.

*"It has to be switched on."* Text from a supported Claude model carries the watermark as it is generated, and a Claude API request needs no change to receive it.

*"It leaves invisible characters that a parser must strip."* The watermark puts no hidden characters into the text and adds no tokens. Code that reads, stores or displays Claude's responses can stay exactly as it is.

*"It identifies who sent the request."* The watermark holds no information about the developer or about the developer's organization.

*"Changing one sampling parameter is harmless."* This belief fails on Claude Opus 4.6, Claude Sonnet 4.6, Claude Opus 4.5, Claude Sonnet 4.5, Claude Haiku 4.5 and Claude Opus 3. Three sampling parameters matter on those models: `temperature`, `top_p` and `top_k`. The risk does not depend on combining them. A request to Claude Haiku 4.5 that gives `top_k` a non-default value and never mentions the other two might return text without the watermark, and the same holds for `temperature` alone or `top_p` alone. The outcome is uncertain rather than guaranteed: the output might lack the watermark. A developer who needs it on these six models sends none of the three parameters.